**Backfilling years of Access Transparency history, and the oldest events have no log position at all. Did we lose something?**

Probably not. The Compliance API's Activity Feed omits `transparency_log_leaf_index` from an Access Transparency event in only two cases:

1. Your organization was not enrolled at the time: before enrollment, or between an un-enrollment and a re-enrollment.
2. The event was recorded before your transparency log (beta) was created. For organizations enrolled before the log was introduced, this covers their earlier history.

The key is then absent rather than `null`, though a robust verifier handles both alike:

```python
has_leaf = event.get("transparency_log_leaf_index") is not None
```

An index-less event dated after log creation and inside an enrolled period is not expected.